# How to finish a DMCA notice with `/ip-legal:takedown --send`

The takedown skill belongs to the ip-legal plugin in Anthropic's claude-for-legal repository. Its send mode drafts a takedown notice under §512(c)(3) of the DMCA, a US federal law. After the drafting and the perjury gate, the last stage runs as follows.

1. **Review the text in chat.** The skill tells Claude to display the notice as plain text and revise it with you before anything is committed to disk.

2. **Read the closing note.** The preview, and only the preview, ends with a warning that begins: "This is a draft DMCA notice for attorney review, not a notice ready to send." It adds that sending is a sworn statement with exposure under §512(f), the provision creating liability for knowing material misrepresentations. A licensed attorney reviews, edits and takes professional responsibility before submission.

3. **Check the citations.** Any case or statute cited, for example in an internal memo around the notice, must be verified on a legal research tool and carry a source tag: `[Westlaw]`, `[CourtListener]`, `[user provided]`, `[model knowledge — verify]` or `[web search — verify]`. Start with those tagged `verify`. When a configured research tool returns little, Claude is to offer you options instead of quietly filling the gap from the web or model knowledge.

4. **Write the notice.** It goes to `<matter-folder>/takedown/<slug>/notice-v<N>.md`, or to a .docx if the service provider accepts one. Most providers take pasted text or a web form.

5. **Record the submission.** Once the notice is submitted, Claude writes `<matter-folder>/takedown/<slug>/submission.md` with the service provider, the designated agent used (address or web form URL), the date submitted, the confirmation ID if one was returned, the URLs targeted, the counter-notice watch date (generally 10–14 business days) and the legal hold refresh.